**In my vault credential for Claude Managed Agents I placed `client_secret` right beside `client_id`. Correct?**

It goes one level deeper. A vault holds MCP server credentials, and for the `mcp_oauth` type, `client_id` is a direct key of the `refresh` block. The OAuth client secret lives in `token_endpoint_auth`, a small array inside `refresh` with its own `type`. Write that array with `'type' => 'client_secret_post'` and the `client_secret` value. In PHP, the `refresh` part of the `auth` array looks like this:

```php
$refresh = [
    'token_endpoint' => 'https://slack.com/api/oauth.v2.access',
    'client_id' => '1234567890.0987654321',
    'scope' => 'channels:read chat:write',
    'refresh_token' => 'xoxe-1-...',
    'token_endpoint_auth' => [
        'type' => 'client_secret_post',
        'client_secret' => 'abc123...',
    ],
];
```

Set it as `'refresh' => $refresh` in the `auth` argument of the beta call `$client->beta->vaults->credentials->create`.